Anyone who wants to know how AI use looks across occupations, tasks, and places can put the question to Claude directly. Those three dimensions are what Anthropic named when it announced a new connector for exploring its data on AI in the economy from inside Claude. That connector is the Anthropic Economic Index connector, and the place to find it is claude.ai.